**Why a commentator's report is ranked one tier lower**

An article from an aggregator or commentator, such as IAPP or Lexology, reports on regulatory action without being the original. Until the primary source has been located, an item of this kind is to be moved down one materiality tier, and it cannot earn the "Always material" classification on its own. Claude receives that instruction from the `reg-feed-watcher` skill, which belongs to the regulatory-legal plugin in Anthropic's claude-for-legal repository.